**Signing in to a Claude apps gateway through an HTTP proxy**

Whether a proxy trips Claude Code's private-network check at gateway sign-in depends on where the proxy's name points. A proxy set in `HTTP_PROXY` or `HTTPS_PROXY` passes if its hostname has only private addresses and fails if it resolves publicly. The developer then has two options: use a private proxy, or bypass the proxy for the gateway host with a `NO_PROXY` entry, copied from the error text. That `/login` error is `Gateway login would go through proxy <proxy>, which is not on a private network`.